Why would a second AWS account get a federation error on each call to Claude Platform on AWS when the first account works? The setup step involved is done per account, one time, ahead of the first request, so any account new to the platform still needs it. Earlier use of Amazon Bedrock is no sign that it was done, as Bedrock does not call for it. The step is enabling outbound web identity federation.